**Finding out which model wrote the latest reply**

To learn whether an agent's own model produced its most recent reply in self-hosted Claude Managed Agents, retrieve the session and compare the model ID it shows with the one the agent names. When a substitute Claude model wrote that reply, its ID replaces the agent's. No event announces the swap. The behavior is model fallback, which the `anthropic` provider offers for requests declined by a safety classifier.